Call History & Reporting is a tag in the Zoom Auto Dialer API with two GET operations, as listed in the Zoom plugin for Claude:

```
GET /dialer/call-history
GET /dialer/call-histories/{callHistoryId}
```

The first is Get Call History, operation ID `GetCallHistory`. The second is Get Call History by ID, operation ID `GetCallDetailsbyCallID`. The two paths are spelled differently: `call-history` is singular, while the by-ID path uses the plural `call-histories`.